**Before queuing a batch of catalog photos by link**

A retailer plans to caption catalog photos in bulk, with each request pointing at a hosted picture through a `url` source. Each of those requests would finish as `errored` if the organization disallows linked media, and the same goes for requests that link to PDFs. Before submitting such a message batch to Claude, it pays to ask an organization admin about the state of **Allow images and PDFs by URL** on the Claude Console's **Capabilities** page.